**One `assistant` message per Resumable Messages turn**

The trailing `assistant` message collects everything a turn has completed in Resumable Messages (beta), the Claude API feature that lets one turn span several requests. It sits at the end of `messages` and serves every response of that turn. For a second resume, and for each one after it, the client extends this same message with the newly completed blocks from `content` and swaps in the new resumption token. It does not create another `assistant` message.